**Q: So after the trading system in Anthropic's Code Modernization Playbook got split up, a settlement failure no longer stopped people from placing orders. Do I have that right?**

A: You do. The playbook's sample scenario, in which an unnamed financial services firm used Claude Code to decompose a monolithic trading system into microservices, lists fault isolation as one result, and describes it as settlement failures not impacting order placement. The scenario credits the decomposition with two other results as well: independent deployment of services, and automatic scaling based on load patterns.